A developer may want to give people a ready-made conversation opener, a template for a common task, or a specialized workflow tuned to one particular use case. What these share is that the user should be able to launch them whenever they like. For on-demand workflows of this kind, the Model Context Protocol (MCP) primitive to choose is the prompt, which is user-controlled.